The `memory_store` session resource in Claude Managed Agents is described by four fields. It attaches a memory store (public beta, text documents that persist across sessions) when a session is created.

- `type` is required and equals `"memory_store"`.
- `memory_store_id` is required and holds an ID of the form `memstore_...`.
- `access` is optional and takes `"read_write"` (the default) or `"read_only"`.
- `instructions` is optional and carries session-specific guidance of at most 4,096 characters.

The object is placed in the session's `resources[]` array.